Marcus is writing an offboarding script for his school district's IT office. He has a spreadsheet of credentials labeled with friendly names like "Developer Key", and he wonders what to put in the URL to retire one of them.

The Claude API's Revoke API Key endpoint takes a single path parameter, `api_key_id`. It is a string holding the ID of the API key, a value that looks like `apikey_01BcDeFgHjKmNpQrStUvWxYz`. The key's `name` is a separate field from its `id`, so Marcus needs a column of IDs in his spreadsheet. The finished request line reads:

```
POST /v1/organizations/api_keys/apikey_01BcDeFgHjKmNpQrStUvWxYz/revoke
```

Since revoking turns a key off for good and can't be undone, he has the script print each ID for review before it sends anything.